Opting in on the client side does not guarantee that browser traffic to the Claude API is accepted. A developer can set `dangerouslyAllowBrowser` to `true` in the Anthropic TypeScript SDK and still see requests from the page fail with status 401. When that happens, the settings of the organization and the workspace are worth checking, because some of them refuse requests made from browsers regardless of the SDK option. Zero data retention, abbreviated ZDR, is a setting with this effect. The recommended place to call the Claude API from is your own back end.